Nothing gets through. At a crop-forecasting startup, each outbound request from every sandbox returns `503`, including requests to hosts on the allowed list. The team runs self-hosted Claude Managed Agents on Kubernetes and has just turned on the egress gateway, the proxy through which sandboxes reach the internet.

When every request gets a `503` error, the probable cause is the cluster's network rewriting the pods' addresses. The `--masquerade-all` option of kube-proxy is one setting that does this. The gateway tells one sandbox from another by the address of its pod, so those addresses must arrive at the gateway unchanged.

The team therefore checks whether kube-proxy runs with `--masquerade-all`, or whether something else in the cluster network rewrites pod addresses. A host missing from `egress.allowed_hostnames` looks different: the gateway refuses that request with a `403` error.